**Fine-grained tool calling and nested values**

Fine-grained tool calling, the Claude API option that disables server-side JSON validation of streamed tool arguments, can deliver nested values sooner. Consider these arguments:

```json
{
  "abstract": "This paper presents a novel...",
  "meta": {
    "word_count": 847,
    "review": "This paper introduces QuanNet..."
  }
}
```

Default streaming holds everything in `meta` until that whole top-level object is complete. With the option enabled, `word_count` might arrive much earlier in the stream. The application takes on the handling of any invalid JSON in exchange.